**Q: I trimmed the model lists in Claude Desktop on 3P and Claude Code, and I remove people from the console when they leave a team. So model access on our cloud provider is locked down, correct?**

Not yet. The model lists in Claude Desktop on 3P (Claude Desktop on a cloud provider) and Claude Code only set what users can pick in those apps. Sessions on a cloud provider authenticate against your provider, and the provider's access policies govern them. Removing a user from the console doesn't end their access to the provider.

Set hard limits at the cloud provider itself. On AWS, for example, denying `bedrock:InvokeModel` by IAM policy or service control policy blocks a model from the start.